In the SaaS example for the contract-review skill of Anthropic's Small Business plugin, every red or yellow flag follows the same three-step pattern. It quotes the contract clause verbatim. It then explains in plain terms what the clause means for the business, under the label "Problem" for red flags (push back before signing) and "Concern" for yellow flags (negotiate if possible). It ends with an "Ask for" recommendation, which usually includes suggested replacement language for the contract.